Deleting a transcript is up to you when an agent runs in a session, because sessions are stateful resources and their transcripts persist until removed. This describes Claude Managed Agents (beta), which covers `/v1/sessions`, `/v1/environments` and `/v1/agents`. The product, including every sub-feature, isn't HIPAA eligible. Zero data retention (ZDR) eligibility is also missing, unless you use self-hosted Managed Agents under Legacy ZDR.